**Proving it works before announcing it**

Ravi, a site reliability engineer at a ticketing company, wants evidence from a real request before telling staff that Claude can reach internal services.

To verify a Claude Tag gateway, the token-checking service between Claude and those systems, he picks a Slack channel where the connection applies, since a direct message won't work. He starts a new thread and asks for a small read:

```text
@Claude call GET /list-services on https://gateway.example.com and tell me what it returns.
```

His gateway logs subjects and decisions, so he checks two things there. The token should have passed every check, and its subject should start with the organization's **Subject prefix**, the value shown in the **Connect a gateway** dialog in the form `wimse://identity.anthropic.com/org/<your organization ID>/agent/`.